# The Five Phases of `complete-review.md`, in Order

The command-development skill of the plugin-dev plugin (anthropics/claude-plugins-official) includes an example called "Multi-Component Workflow". It is a single Claude Code plugin command, `commands/complete-review.md`, that puts scripts, an agent, a skill and a template to work on one file.

```markdown
---
description: Comprehensive review using all plugin components
argument-hint: [file-path]
allowed-tools: Bash(node:*), Read
---

Target file: @$1
```

The `@$1` reference pulls in the file passed as the first argument. The environment variable `${CLAUDE_PLUGIN_ROOT}`, used below, gives portable paths to the plugin's own files.

**Phase 1: Automated Analysis.** Inline bash, written with an exclamation mark before a backticked command, runs the plugin's analyzer:

```markdown
Run plugin analyzer: !`node ${CLAUDE_PLUGIN_ROOT}/scripts/analyze.js $1`
```

**Phase 2: Deep Review.** The prompt launches the code-quality-reviewer agent, which is to examine code structure and organization, error handling patterns, testing coverage and documentation quality.

**Phase 3: Standards Check.** The coding-standards skill is used to validate naming conventions, code formatting, adherence to best practices and framework-specific patterns.

**Phase 4: Report Generation.** All findings are compiled into a report that follows a template:

```markdown
Template: @${CLAUDE_PLUGIN_ROOT}/templates/review-report.md
```

**Phase 5: Recommendations.** The command asks for prioritized action items at three levels. Critical issues are marked "must fix", important improvements "should fix", and nice-to-have enhancements "could fix". Every item is to carry specific file locations and suggested changes.